While proofreading, an intern notices that the sales chart in a preview spans eight quarters while the growth chart two figures later has only four bars. She flags it as a possible rendering bug.

It is intended behavior in the earnings-preview-single skill, part of the S&P Global partner plugin in the GitHub repository anthropics/financial-services. Figure 3, the revenue growth y/y % chart, compares each quarter's revenue with the same quarter a year earlier, so it needs both values. The skill tells Claude to include only quarters where both current and year-ago data exist. With 8 quarters fetched, that is typically the most recent 4. Quarters where year-over-year growth cannot be computed are left out, and the skill states that the chart should have 4 bars, not 8. Figure 1, revenue and diluted EPS, still covers all 8 quarters.